**Keeping a post-upgrade change log for self-hosted Claude Managed Agents**

Changes made after an upgrade of self-hosted Claude Managed Agents affect how you can later roll back to the release that you ran before. A running log makes that work easier to plan. This example is for a deployment whose old release is 0.18.0.

| Change after the upgrade | What it means for a rollback |
| --- | --- |
| Added TLS for the egress gateway | Undo it while the new release still runs. |
| Set `skills.store` on all servers at the same time | Releases 0.18.0 and earlier refuse the database, even if the setting is removed later. |
| Ran PgBouncer 1.26 or later in transaction mode | Releases 0.18.0 and earlier can stall, so leave transaction mode. |
| Put a new secret in `.env` | Save a copy of the file before rolling back. |

For each added setting, the rollback steps are in the documentation inside the new release's archive. Some settings, like the TLS entry, have to be undone before the new release stops, and you should record whatever you undo. The archive's `CHANGELOG.md` lists extra work for going back from each release.

The `skills.store` entry decides the method. An upgrade's database migration can't be reversed, so a refused database means restoring the backup and losing what was written since the backup started.

The last entry is part of a wider rule that holds for a redeploy and for a restore. Repeating the upgrade overwrites the new release's configuration, so copy it first: the values files on Kubernetes, or `.env` and `compose.config.yaml` from the new Compose directory on Docker Compose. The Compose files might be the only place where a secret is kept.